A research software engineer maintains several repositories of different kinds. She wants example layouts for the context file that Claude Code reads, matched to the kind of project, and she is looking for where they are kept.

The claude-md-improver skill, part of the CLAUDE.md Management plugin in the GitHub repository anthropics/claude-plugins-official, keeps its CLAUDE.md templates in a separate reference file, organized by project type. CLAUDE.md is the file that supplies project context to Claude Code. The skill's `SKILL.md`, in `plugins/claude-md-management/skills/claude-md-improver/`, links to the templates with this relative path:

```
references/templates.md
```

Templates also play a part in the audit itself, since the skill's description says that it evaluates quality against templates before it outputs a quality report and makes targeted updates. The detailed scoring rubrics are in a different file, `references/quality-criteria.md`.